To find out which value of a Claude for Government Config setting applies and where it originated, a tenant administrator or organization owner expands that setting on the Config page. For telemetry headers and other settings that could hold secrets, the display confirms only that something has been set, and the contents are never shown back. This expanded display is called the chain view, after the chain of levels through which each setting is resolved.